Research synthesis is one of the use cases on Anthropic's Claude for Life Science Teams page. Anthropic says Claude can survey hundreds of papers in hours instead of weeks. Claude synthesizes findings across PubMed, bioRxiv and proprietary databases, identifies contradictions, and generates testable hypotheses with verifiable citations tailored to the team's research questions, according to Anthropic.